The revenue growth chart in the report template of S&P Global's earnings-preview-beta skill is a bar chart with conditional coloring: green bars mark quarters of positive growth and red bars mark negative ones. It has no legend. The template marks one rule as important: a quarter belongs on the chart only when both it and the year-ago quarter exist in `financials.csv`, and labels must not be passed for quarters without year-over-year data. Starting from 8 quarters of raw data, this typically produces 4 bars rather than 8.

```js
createRevGrowthChart('chart-rev-growth',
  ['Q1 FY25','Q2 FY25','Q3 FY25','Q4 FY25'],
  [6.0, 4.8, 3.1, 2.7]
);
```